Before writing the loader for his editor plugin, Dmitri wants to know what other tool builders usually return to the model. His plugin already reads each package's name and summary at startup, and sending them again later seems redundant to him.

Among existing Agent Skills implementations that use a dedicated activation tool (a tool such as `activate_skill` that takes a skill name and returns its content), most return only the body of `SKILL.md`. The harness, the agent software around the model, extracts `name` and `description` from the YAML frontmatter during discovery, the scan for skills at session startup. For activation it parses and strips the frontmatter and returns just the markdown instructions.

Dmitri follows that majority. Returning the full file also works in practice, and it keeps fields such as `compatibility` visible to the model.